If two people must both receive risk detection alerts from self-hosted Claude Managed Agents, list both addresses, and each will get all the alerts. In this settings file, `alerts@example.com` and `user@example.com` receive every alert, sent from `cma-server@example.com`:

```yaml
mail:
  host: smtp.example.com
  from: cma-server@example.com
  recipients:
    - alerts@example.com
    - user@example.com
```

The list is the `mail.recipients` setting and the sender is `mail.from`. Email needs both of them, along with `mail.host`.